# Change request: replace a partial block with a whole-host block

**System:** Claude Tag Bundle domain entries, managed with the Claude Tag API (beta, Claude Enterprise only) and the Python SDK. The environment is hosted by Anthropic.

**Current state.** A block entry, the kind of domain entry that refuses matching requests, covers `tools.example.com` only for `POST` requests matching the path pattern `/export`.

**Problems.**

1. *The pattern is loose.* Path patterns are RE2 regular expressions, compared with the decoded path minus its query string, and they can match anywhere. `/export` therefore also hits `/export-old` and `/team/export/list`. Starting with `^` anchors it, but `^/export/` misses `/export` itself.
2. *The block is less dependable than a full one.* The service might offer the same export under another path or method.
3. *The rest of the host is affected.* With a partial block, Agent Proxy (which enforces domain entries) decrypts requests to the unblocked part of the host, as it does for an allow entry's hosts. That breaks certificate pinning and client certificates, so some tools can fail.

**Change.** Nobody needs the host, so block all of it. `None` makes a block entry match every port, method and path:

```python
import anthropic

client = anthropic.Anthropic()

domain = client.beta.organization.claude_tag.bundles.domains.update(
    "apr_01Tk7mWb4XcQ9dF2yLs8Vn3e",
    bundle_id="capp_011CZkZjLP1cWxj5EtMmdgbq",
    match={"ports": None, "methods": None, "path_patterns": None},
    action={"type": "block"},
)
```

**Remaining risk.** This Bundle is attached to a workspace. Its block overrides allow entries and credentials in other Bundles at the workspace level. It doesn't override a narrower level: a channel whose attached Bundle allows `tools.example.com` can still reach the host.